Text files, code, PDFs, DOCX documents, Excel files, images, and structured data are all within reach of the file operations of a single plugin, going by its own listing in the Claude marketplace on claude.com. The listing describes its scope as "file operations across text, code, PDF, DOCX, Excel, images, and structured data." That plugin, an MCP (Model Context Protocol) server that also covers terminal commands and process management, is called Desktop Commander.